Cataloguing a crate of 400 vinyl records takes a record shop's agent too long, so the developer wrote an outside script that loops over the albums and stitches the results together. His agent can hand tasks to two fixed helpers, but it cannot launch such a batch itself or invent a new kind of helper.

The limit comes from the `coordinator` type in the agent's `multiagent` block in Claude Managed Agents (beta). The API still accepts both `coordinator` and `multiagent_20261001`, and each lets an agent delegate to listed subagents and consult an advisor model. A `coordinator` agent, however, can neither start workflow runs nor define subagents itself.

With `multiagent_20261001`, the agent can write a workflow, a program that runs many agents in the background and combines their results, which can replace his script. On Amazon Bedrock only `coordinator` is accepted, and advisor models are unavailable.